The titles that Claude Code generates for sessions follow the language of the conversation until you configure otherwise. Both those titles and voice dictation take their language from the same key that sets Claude's default response language, `language`. A value such as `"french"` therefore affects replies, dictation and titles together. Responses can be in any language whose name Claude can read, but dictation is limited to a fixed list of supported dictation languages.